**Editing `system` or `tools` for input reduction**

The `system` and `tools` fields of a Claude API request are what input-reduction changes edit. Trimming the prompt, deferring tool definitions and adding a tool that returns only the needed data all modify one of them. A change to the tools, or an edit to anything already sent, can restart the prompt cache. Make these changes between conversations, not in the middle of one.